Consider an MCP tool result that repeats, word for word, both credentials sent through `agent_token_header` by a self-hosted Claude Managed Agents server. The agent's signed JWT is replaced with `[agent token removed]`, since this is a simple echo. The other credential is left exactly as the tool wrote it, because the server does not remove secrets stored in a vault from tool results.